# How to cap tool memory in Claude Code on Linux and WSL

A runaway build can take the memory that the rest of a session needs. Claude Code v2.1.233 or later can cap it on Linux and WSL.

**1. Set a size.** `CLAUDE_CODE_TOOL_MEMORY_LIMIT` accepts a byte count, or a number with a `K`, `M`, `G`, or `T` suffix. Values it can't read as a size, such as `4e9`, are ignored. `0`, `off`, `false`, `no`, or `none` switches the cap off.

**2. Size it for the whole session.** Bash, PowerShell, and Monitor tool commands all share the one cap (Monitor commands ran outside it before v2.1.246). When they can't stay under it, the kernel kills a command.

**3. Choose exemptions.** On v2.1.246 or later, `CLAUDE_CODE_TOOL_MEMORY_CGROUP_EXCLUDE` takes a comma-separated list of process kinds to exempt, and every unlisted kind is capped. The kinds are `mcp` (local MCP servers), `lsp` (language servers), `hooks`, `plugin`, `helper` (Claude Code's own helper commands, such as `git`), and `agent` (child Claude Code processes). Use `none` to cap every kind, or `all-new` to cap only the three tools. Unknown names are ignored. Even under `none`, a hook that can block or change an action's outcome stays uncapped, along with any MCP server it calls, so a kernel kill can't let a blocked action through.

```bash
export CLAUDE_CODE_TOOL_MEMORY_LIMIT=4G
export CLAUDE_CODE_TOOL_MEMORY_CGROUP_EXCLUDE=lsp,helper
claude --debug
```

**4. Check the log and relaunch.** The cap is a memory cgroup. If setup fails, commands run uncapped and the `claude --debug` log gives the reason. The first process Claude Code starts fixes the on or off result, so launch `claude` again after changing or removing the value or repairing the setup.